Sara's editor extension shows a file tree of the folders an agent is working in. When a second repository is added partway through a session, the tree stays out of date until a timer she wrote checks again.

A lifecycle hook in the Claude Agent SDK for TypeScript replaces the timer. Version 0.3.219 added the `DirectoryAdded` lifecycle hook event to the control protocol. It fires when a new working directory is registered mid-session.

Sara handles `DirectoryAdded` and refreshes the file tree from that handler, so the update happens when the directory is registered. The event concerns directories added during a session, so she keeps her existing startup code for drawing the initial tree. The extension needs 0.3.219 or later.